A lawyer's judgment is the last step in the workflow Anthropic lays out for its legal tools. First a legal professional supplies documents and sources, then Claude does the first pass, and finally a lawyer applies judgment to what comes back. Each output or answer links back to where it came from. Before adding any data or connectors, users can look at a built-in example showing how the work fits together. These features belong to every artifact, or interactive tool, in the Claude for Legal gallery.